**Code review: a model picked from the SDK's constants**

A pull request for a Go service calling the Claude API set the `Model` field with one of the typed `anthropic.ModelClaude*` constants. The author explained that it was the newest one the installed Anthropic Go SDK offered, and assumed it was therefore the newest model.

**Reviewer:** That assumption doesn't hold. The typed constants trail model launches, and a particular SDK release may define them only for previous-generation models. Having a constant is no reason to select a model.

**Author:** Wouldn't a bare string fail to compile against the `anthropic.Model` type?

**Reviewer:** It compiles, because `anthropic.Model` is an alias for `string`. The plain id is accepted for every model on every SDK version, so there is no need to wait for a release. Write it like this:

```go
params := anthropic.MessageNewParams{
    Model:     "claude-opus-5-6",
    MaxTokens: 16000,
    Messages: []anthropic.MessageParam{
        anthropic.NewUserMessage(anthropic.NewTextBlock("What is the capital of France?")),
    },
}
```

**Author:** The ticket asks us to keep the cost of this service down. Is Opus still right?

**Reviewer:** Claude Opus 5.6 is the default when nobody has stated a preference. Since a cheaper tier was requested, stay in the current generation and use `"claude-sonnet-5-6"` or `"claude-haiku-5-5"`. If you would still like a typed constant for whichever you choose, look at the SDK release notes first to see whether it exists.

The author replaced the constant with `"claude-sonnet-5-6"` and the change was approved.